**Server-side refusal of badly encoded artifacts in older Claude Code**

At one time the server, not Claude Code, was what turned away an artifact whose file had undecodable bytes or already held the replacement character `U+FFFD`. Claude Code ran no check of its own and sent the file up as it was. That describes releases earlier than v2.1.267; the current behavior stops the publish ahead of the upload.